A theater-lighting rental company needs an equipment checkout tool for a festival next week, with login through Claude accounts. Waiting on an outside approval doesn't fit the calendar, so the developer asks whether any route skips it.

Sign in with Claude (beta) has two. The first suits a staff tool: on the OAuth app's **Settings** tab in the Claude Console, select your organization under **Who can link** and save. The status becomes **Active** with no review, and only members of that Claude Console organization can sign in. Opening the app to other people later can stop members from signing in until Anthropic approves it.

The second depends on billing. If Anthropic invoices your organization, the app is live as soon as you publish it.